An independent analyst finished her projection spreadsheet with Claude yesterday and closed the conversation. This morning she opens a new one for the valuation and is unsure whether yesterday's file will be picked up.

With the initiating-coverage skill from Anthropic's financial-services repository, the answer depends on the session. Within the same session, a task's outputs are automatically available to later tasks. Across different sessions, the user must reference earlier outputs explicitly. The skill gives two sample requests:

```
"Use Task 3 with the model from yesterday at [path]"
"Use Task 5 with the research document at [path]"
```

The first fits her case, since Task 3 is valuation and requires the Task 2 financial model. She replaces [path] with the file's location. Task 3's input check is that the model exists and is accessible.